The two-step address check in Sign in with Claude (beta) tests a stored address against the ID token's `email` claim. Lowercase only A to Z in both, avoiding built-in case functions because they might change other letters. Then require the whole strings to be identical, with dots and anything after `+` kept. An account whose address differs stays unchanged. In Python:

```python
def lower_a_to_z(address: str) -> str:
    return "".join(
        chr(ord(c) + 32) if "A" <= c <= "Z" else c for c in address
    )


def same_address(stored: str, claim: str) -> bool:
    return lower_a_to_z(stored) == lower_a_to_z(claim)
```